`client.beta.agents.create` defines a Claude Managed Agents agent in the TypeScript SDK. A minimal call passes a `name`, a `model` and a `tools` array. The example names the agent "Coding Assistant", selects `claude-opus-5-6`, and adds `agent_toolset_20260401` enabled by default under the `auto` permission policy, with both web tools disabled.

```typescript
const agent = await client.beta.agents.create({
  name: "Coding Assistant",
  model: "claude-opus-5-6",
  tools: [
    {
      type: "agent_toolset_20260401",
      default_config: { enabled: true, permission_policy: { type: "auto" } },
      configs: [
        { name: "web_fetch", enabled: false },
        { name: "web_search", enabled: false },
      ],
    },
  ],
});
```